**Q: My Opus 5.5 agent on the Claude API looks up several facts before it decides anything. Should every lookup use Opus and carry the whole policy manual?**

They don't have to. A low-latency pattern shown in the Claude Cookbook on November 2, 2026 kept Opus 5.5 as the main agent deciding an insurance claim and handed three independent lookups to faster, cheaper Haiku 5.5 subagents. Each subagent was a separate Messages API request, and they ran side by side. Only Opus 5.5 received the underwriting manual, because the subagents just looked up facts in the claim record. Every request ran at low effort, and the answers were checked to make sure accuracy didn't degrade. If you split your agent this way, run the same kind of check against known correct answers.